Luc builds internal tools for a retailer that runs on Google Cloud. He has a project ID, a workspace ID and an agent ready to go, and he needs the exact address that starts a run. Simply appending `/v1/sessions` to the Google hostname was his first guess.

The address is longer than that. On Google Cloud (Anthropic managed), a Claude Managed Agents session is created with a POST request to the beta Create Session endpoint at:

```bash
https://claude.googleapis.com/v1/projects/$ANTHROPIC_GOOGLE_CLOUD_PROJECT/locations/global/workspaces/$ANTHROPIC_GOOGLE_CLOUD_WORKSPACE_ID/invoke/v1/sessions
```

Reading from the left, the path names the project, the `global` location and the workspace. Then comes `/invoke`, and the API path `/v1/sessions` follows it. `/v1` therefore appears twice, once directly after the host and once after `/invoke`. Luc sets the two variables, authenticates with a Google Cloud access token in the `Authorization` header, and includes `anthropic-beta: managed-agents-2026-04-01`.